**Q: Is governance for Claude a one-time setup job that an investment firm can finish at launch?**

No. Anthropic's guide "The AI Investment Firm" says that the investment in governance continues throughout the life of the program. The governance that it says firms need to establish addresses three questions: who can publish skills (the form in which a team's methods are written down for everyone to run), what data each workflow can reach, and who owns the results. Those same three items appear on the guide's AI maturity curve, where governance covering them is part of what moves a firm from the third level, "Department KPIs", to the fourth, "Core business processes".